Two days before meeting investors, the founder of a small bicycle repair chain wonders how he can look over his pitch deck, fix what reads badly and then show it, and in what order those steps happen.

The Cue — Beyond Slides plugin in the Claude marketplace lays out that order in one sentence of its listing: "Open a private preview, revise it in Claude and present with cue." There are three steps. First he opens a private preview of the presentation made from his notes. Next he makes his revisions in Claude. Finally he presents the deck with cue.

The division of work is useful for him to remember: changes happen in Claude, and the presenting happens with cue. Pitch decks are among the formats that the plugin produces from notes, along with animated presentations and workshop slides.